An operations engineer at a hotel-booking company configured identity tokens to last two hours. The guest-messaging service that calls the Claude API fails with a `401`, and the Claude Console's **Authentication events** tab says `jwt_lifetime_too_long`.

That service uses Workload Identity Federation, which exchanges a JWT-SVID (the JSON Web Token that Idira Secure Workload Access, or SWA, issues to a workload) for an Anthropic access token. By default, Anthropic rejects JWT-SVIDs that last longer than `3600` seconds.

Two fixes exist, one on each side. In SWA, lower the trust domain's `jwt.token_ttl`; `3600` seconds or less fits the default. In the Claude Console, raise the maximum lifetime on the federation issuer so that it accepts the longer tokens.